Kenji's warehouse ordering assistant loses a half-built order whenever the laptop drops its connection. He also cannot tell whether the helper agents it launches will see that order or start empty.

Both puzzles come from sessions in the Model Context Protocol (MCP). According to SEP-2567, a Final proposal created 2026-03-11, almost no clients then resumed a prior session after a disconnect or restart. There was also no convention for subagents: one might share its parent's session or get its own.

SEP-2567 removes sessions and leaves explicit state handles, which are server-minted IDs that the model carries. Kenji's orchestrator calls `create_basket()` once and passes the resulting `basket_id` to each subagent that should share the order, and each one calls `add_item(basket_id, ...)`. The same ID can be handed to a new conversation. Handles are a tool-design pattern with no schema or wire format.